A plot of TTLT, or time to last token, is merely indicative when sweep cells ran under unequal concurrency loads, as their wall-clock latencies cannot be compared; token counts and cost stay valid. That caveat accompanies advice to run all cells of all trials at once, given that most harnesses already retry on 429 responses. The launch itself belongs in the main session as a background process, since a subagent that exits after starting it tends to leave the process tree reaped mid-run. Claude receives these instructions from the eval-audit-and-sweep skill.